A fintech team's chat export script worked until someone switched it from creation order to last-update order. It now fails with a 400 error when resuming from the position stored the night before.

In organization-wide queries to the Compliance API's List chats endpoint (Claude Enterprise, no `user_ids[]`), cursors such as the `last_id` reused as `after_id` are opaque and bound to the sort key. An `after_id` issued under `order_by=created_at` is rejected with a 400 error under `order_by=updated_at`, and the reverse holds too. The script needs a fresh walk under the new order and must save the cursor that walk yields.

Time filters have to match the sort key as well:

- `updated_at.*` bounds pair with `order_by=updated_at`.
- `created_at.*` bounds pair with the default `order_by=created_at`.

A leftover `created_at.gte` filter in the script must therefore be dropped or replaced with `updated_at.gte`.